**How to check an `oncall-handoff` report before posting it**

These steps review a rotation handoff written with the report template of the `oncall-handoff` skill, from the claude-tag-oncall plugin in anthropics/claude-tag-plugins. They apply when the team has not defined its own template.

1. **Check the links.** Anything a reader might want to open carries a link: incidents, threads, monitors, changes and tickets. Three kinds of entry have a fixed requirement. Each incident block, each open item and each row of the alerts table links the Slack thread where the matter was handled, and also the incident channel when one exists. An incident channel is a short-lived Slack channel opened per incident (or a shared alerts feed). An open item takes this shape:

```
- `<item>` — `<next step, imperative>` — `<who, plain-text name/team>` — `<thread link>`
```

2. **Look for double counting.** The rule is "One home per item." Compare the alerts table with the incident blocks. An alert that belongs to an incident is counted under that incident and does not appear again in the table.

3. **Remove empty headings.** The template has five sections, and fewer on a quiet window. When one has no content, it is deleted. Writing "None" or "N/A" under it is never allowed.

4. **Fix the times.** Every time is absolute and states its timezone.

5. **Fix the names.** People are named in plain text. Any @-mention is replaced by the plain name, including in the owner field of an open item.

The finished report should fit on two phone screens.